**Fresh eyes or full context? For a long Claude Fable 5 task, I assumed the agent that wrote the code is the best reviewer because it knows every decision.**

Fresh eyes tend to win. Separate verifier subagents, which are additional agents started with fresh context, tend to outperform self-critique, where the agent that did the work also judges it.

Two steps follow for long-running tasks on Claude Fable 5. Make self-verification explicit in the prompt instead of leaving it implied. Then direct that the checking be done by subagents against the specification. The recommended wording asks Claude Fable 5 to establish a method for checking its own work at an interval you choose, and to run it every interval, "verifying your work with subagents against the specification."